**Claude Cowork use cases: what goes in and what comes back**

Anthropic's Claude Cowork product guide includes a "Popular use cases" chapter on what it calls seven of the most common ways knowledge workers use Claude Cowork. They range from research synthesis and meeting prep to inbox triage and catching up after time away. Every case follows one layout: the situation, what to ask, what comes back, and tips for better results. The guide says the named job roles are illustrative and that the patterns generalize across a wide range of work.

Three of the cases show how the output differs with the material.

**Research synthesis.** A competitive intelligence analyst connects a folder of articles, PDFs, screenshots and notes. According to the guide, Claude Cowork reads the folder and saves a structured markdown brief in the location the user specified, with inline citations that tie each point to a source file. Before starting, it will usually ask one or two clarifying questions about audience, length or which sources to prioritize.

**Recurring reports.** An engineering manager points Claude Cowork at a template file and at the places the content always comes from: an Asana board for shipped items, a metrics CSV and a Slack channel for blockers. The guide describes the result as a filled-in draft that matches the template's structure and is grounded in real files and real messages.

**Comparing options.** A finance analyst has five vendor proposals as PDFs. Claude Cowork produces an .xlsx spreadsheet with one row for each option and one column for each criterion, along with a written rationale. Where a proposal says nothing about a criterion, the guide says Claude Cowork will note that silence rather than guess.